After a successful pilot, a property management company wants Claude on several hundred desktops. The pilot group all used one shared secret, and the systems administrator, Devon, wants each employee to use their own work account this time.

In-app Entra ID sign-in is the approach for a broad rollout of Claude Desktop on 3P (third-party) with Microsoft Foundry that needs per-user identity. Users sign in with their Microsoft Entra ID account inside the app. Three configuration keys control it:

- `inferenceFoundryTenantId`
- `inferenceFoundryClientId`
- `inferenceFoundryAuthFlow`

Devon distributes the tenant and client IDs in the managed configuration. Sign-in can happen through a device code, the system browser, or the OS identity broker. The device-code flow is the default, so he sets `inferenceFoundryAuthFlow` to `browser` or `broker` when he wants one of the other two. The approach also requires registering an application in Microsoft Entra ID.